**Q: I've heard about `/effort ultracode`. Do I need that, or some special keyword, to get a dynamic workflow from the Python Agent SDK?**

Neither is needed. The keyword trigger and the `/effort ultracode` mode are additions in the interactive Claude Code CLI. From the Claude Agent SDK, a plainly worded request is enough.

Write something like "use a workflow to fact-check this report." Claude, for example `claude-sonnet-5-5` running through the SDK, treats a direct request like that as an opt-in to orchestration-as-a-script: it writes a JavaScript script that the runtime executes instead of working turn by turn. You still have to allow the `Workflow` tool in `allowed_tools` and run `claude-agent-sdk` 0.2.90 or later, which bundles a CLI that meets the Claude Code v2.1.154 minimum.